Buying through Claude Marketplace, where part of an Anthropic commitment goes toward a partner's Claude-powered product, is in limited preview and depends on eligibility. An organization can find out whether it qualifies in either of two ways: by selecting "Request to buy" or by contacting its Anthropic account team. If it is eligible, its purchases count toward a portion of its Anthropic commitment.